A security analyst at a publishing house tracks problems in GitHub's code scanning alerts and wants vulnerability findings from the automated scan listed there too.

With the Claude Security plugin's GitHub Action, she adds `security-events: write` to `permissions` (plus `actions: read` in the scheduled workflow) and two steps after the action step. The first locates the SARIF results file, and the second uploads it. Both use `!cancelled()`, so they run even when the job fails on findings.

```yaml
      - name: Find the report
        id: claude-security-report
        # Runs even when the job fails on findings.
        if: ${{ !cancelled() }}
        run: |
          REPORT="$(cat "$RUNNER_TEMP/claude-security-report-dir" 2>/dev/null || true)"
          echo "sarif=${REPORT:+$REPORT/CLAUDE-SECURITY-RESULTS.sarif}" >> "$GITHUB_OUTPUT"

      - uses: github/codeql-action/upload-sarif@v4
        if: ${{ !cancelled() && steps.claude-security-report.outputs.sarif != '' }}
        with:
          sarif_file: ${{ steps.claude-security-report.outputs.sarif }}
```

The report directory's path is read from `$RUNNER_TEMP/claude-security-report-dir`, and the upload is skipped when none is found.